**Q: How can I see who asked for a connector? I'm using Go with Anthropic's SDK.**

Call `client.Beta.Organization.ConnectorRequests.Requesters.List`, a beta method in anthropic-sdk-go that lists the requesters behind a connector request. Give it a `context.Context`, the `directoryConnectorID` string that identifies the request, and a params value:

```go
var params anthropic.BetaOrganizationConnectorRequestRequesterListParams
page, err := client.Beta.Organization.ConnectorRequests.Requesters.List(ctx, directoryConnectorID, params)
```

This sends GET /v1/organizations/connector_requests/{directory_connector_id}/requesters. What comes back is a `*pagination.PageCursor[anthropic.BetaConnectorRequestRequester]` and an `error`. The items have their own type, `anthropic.BetaConnectorRequestRequester`, which is different from the `anthropic.BetaConnectorRequest` type that describes the request itself. `Requesters` is nested under `ConnectorRequests`, so include both names in the call chain.